**Q: Can a Claude Code status line show session time and lines changed? And does the clock keep running if I quit and resume tomorrow?**

Both are available in the `cost` object of the JSON that Claude Code sends to your status line script:

```json
{
  "cost": {
    "total_duration_ms": 45000,
    "total_api_duration_ms": 2300,
    "total_lines_added": 156,
    "total_lines_removed": 23
  }
}
```

`cost.total_duration_ms` is the wall-clock time the session has been running, in milliseconds. It accumulates across resumes and leaves out time while the session isn't running, so the overnight gap isn't counted. `cost.total_api_duration_ms` is the total time spent waiting for API responses, also in milliseconds. `cost.total_lines_added` and `cost.total_lines_removed` count the lines of code changed.